**An unused setup token is harmless, isn't it? We've decided to bring our own certificates to the Claude Enterprise MCP tunnel, so I figured I'd ignore it.**

Don't leave it in place. A setup token is the Owner's token that lets the tunnel stack's setup component add a certificate authority (CA) to the tunnel, through the tunnel certificate API (in beta). When a tunnel already has one and you use your own certificates, two things come before any certificate work: revoke the setup token, and check the tunnel's CAs.

This applies to both options that count as your own certificates, **Your own CA** and **Your own server certificate**. After revoking and checking, go on with the certificate setup for the option that you chose. If the deployment steps later ask you to revoke the setup token, skip that step, because it's done.